Unresolved class names in Claude streaming code usually point to a missing import, and the Anthropic Java SDK spreads its streaming classes over three packages. The object that wraps the stream comes from the HTTP core, the event collector from the helpers, and the event and final message types from the message models.

```java
import com.anthropic.core.http.StreamResponse;               // wraps the stream
import com.anthropic.helpers.MessageAccumulator;             // collects events
import com.anthropic.models.messages.Message;                // final result
import com.anthropic.models.messages.RawMessageStreamEvent;  // one event
```